Addepar MCP, Addepar's connector on the Claude marketplace, is set up by authenticating with an Addepar account. The listing states that no API keys are required and that no manual configuration is required either. The connector brings portfolio data and intelligence into Claude so that investment professionals can ask about their firm's Addepar data in plain language.